`param.IsOmitted` and `param.IsNull` are the inspection pair for request fields in the Anthropic Go SDK. The first accepts any value and confirms the presence of a field tagged `omitzero`, which includes the `Of`-prefixed variant fields of a request union. The second returns true when a field was set with `param.Null[T]()` or `param.NullStruct[T]()`. Here `p` and `Point` are illustrative:

```go
p.Name = param.Null[string]()
p.Point = param.NullStruct[Point]()

param.IsNull(p.Name)  // true
param.IsNull(p.Point) // true
```